**Limiting what an agent may reach**

A valid signature doesn't settle whether an agent in a self-hosted Claude Managed Agents deployment may use a given MCP server or hold given permissions. The authorization server decides both for every workload authorization grant (the deployment's signed JWT). A request that names no permissions is still checked: the agent must be allowed the server's default. The MCP server arrives in the `resource` parameter, and the requested permissions arrive in `scope`.